### Where does the opening message belong in my script?

*I have two pieces for a Claude Managed Agents session with custom tools: a Python `with` block that streams events, and a call that sends the user's prompt. Does the prompt go above the block or inside it?*

Inside it, before you start iterating. The pattern is stream-first: open `client.beta.sessions.events.stream(session.id)`, and send the `user.message` that begins the turn only once the stream is live.

```python
with client.beta.sessions.events.stream(session.id) as stream:
    client.beta.sessions.events.send(
        session.id,
        events=[{"type": "user.message",
                 "content": [{"type": "text", "text": "Run the unit tests."}]}],
    )
    for event in stream:
        ...  # answer agent.custom_tool_use events here
```

Plan for reconnection too. A stream can fail, or close without an error before the turn finishes, so reconnect until you read the status that ends the turn.